The `/mcp` command in Claude Code is how a user confirms that the Synapse.org connector is available after connecting it in Claude, signing in with the same account and restarting.

```
/mcp
```

The connector should appear in the claude.ai section of the resulting list. When it isn't shown there, the user selects Show unused connectors, found at the end of that section.